Proactive polling with `tasks/get` is an option that the Model Context Protocol (MCP) proposal SEP-1686 (created 2025-10-20) allows for sHTTP without stream support. If either the client or the server does not support SSE streams, notifications cannot be delivered, including `notifications/tasks/created`, which normally signals that a task is ready. Clients may then poll `tasks/get` using exponential backoff. The proposal warns that doing so is nonstandard and may result in unnecessary polling attempts if the server doesn't support tasks. SEP-1686 is a historical record of experimental tasks in the `2025-11-25` specification.